Margaret, a technical writer, has put together several skills for Claude around editing product manuals. So far she has passed them to colleagues by hand. She would like strangers to be able to discover them in Claude's directory, so she looks for a way to submit each skill individually.

She will not find one, because the directory does not treat skills as a submission type of their own. Skills reach the directory inside a plugin. Margaret therefore bundles her skills in a plugin and submits that plugin.

The **MCP connector** option in the developer portal at claude.ai/directory/manage is not the right choice for her, since a connector submission is an MCP server. Eligibility is the same either way: anyone on a paid Claude plan can submit through the portal, and plugins and connectors share the same plan, role and organization requirements.